**Q: I denied a command in one Claude Code session. What stops Claude from messaging my more permissive session and getting it to run the thing instead?**

Permission boundaries stay with each session in Claude Code's cross-session messaging, and two safeguards apply. On the sending side, Claude is instructed never to ask another session for an action that was denied or blocked in its own session, or that its own permission settings would block. It's told to bring that work back to you. On the receiving side, a message doesn't bypass anything: the receiving session's own permission prompts and rules still govern whatever the message requests. The first safeguard is an instruction to Claude, and the second is whatever permissions you've configured in the session that receives the message.